**Can I just concatenate every `content_block_delta` from Claude into one string?**

*Simple chat app, raw server-sent events from the Messages API.*

Not safely. Every `content_block_delta` event holds a `delta` with its own `type`, and that delta updates one content block, identified by `index`. The `index` matches the block's position in the final Message's `content` array. Text is only one delta type:

```sse
event: content_block_delta
data: {"type": "content_block_delta","index": 0,"delta": {"type": "text_delta", "text": "ello frien"}}
```

Here the `text_delta` adds `ello frien` to the `text` block at index 0. As the example shows, a chunk can begin or end mid-word. Other deltas, such as `input_json_delta` for tool calls and `thinking_delta` for thinking, carry different fields and update other kinds of blocks. Check `delta.type`, and keep a separate buffer for each `index`.